Jumpcut observed a dramatic increase in two measures after integrating Claude into ScriptSense, its screenplay analysis product: the quality of the generated script coverage and reported user satisfaction. Anthropic's case study, which names Claude 3 Opus as Jumpcut's model, says the coverage started to capture nuances in complex screenplays that had previously been missed, such as certain types of humor and implied character motivations.